**Role-based permissions on Claude Enterprise plans**

An organization on a Claude Enterprise plan does not have to give every member identical permissions. Role-based permissions let it decide which features and which connectors a given team or group can use. They also let it hand out pieces of administration, such as billing or user management, to particular people.

Two building blocks do the work. A custom role is a named set of grants, and a group is a set of members to which roles are assigned.

**Two switches for each capability.** When a setting is managed by role-based access control (RBAC), a member gets the capability only if it is on in two places: in the organization's settings and in the role. A role that grants Cowork has no effect while Cowork is off for the organization. Turning Cowork on for the organization is likewise not enough for a member whose custom roles leave it out.

**Grants add together.** Permissions from custom roles are additive. A member who receives a base role and a second, narrower role holds the capabilities of both, and the two roles compose without conflict.

**The recommended structure.** Additive permissions are the reason the "base plus additive roles" pattern suits most organizations, and it is the recommended approach for them. It is built in three parts:

1. A "Standard Access" role holds common features such as web search, memory, and projects.
2. An "All Users" group assigns that base role to every member.
3. Small additive roles each grant a specific capability and reach selected members through additional groups. A "Cowork Enabled" role, for example, adds only Cowork.

Under this structure, a member of both "All Users" and the group holding "Cowork Enabled" can use web search, memory, projects, and Cowork, provided that each of those features is also enabled at the organization level.